`"error"`, as the value of `thinking.block_binding.prefix_mismatch_behavior` (beta header `thinking-binding-controls-2026-08-01`), makes the first request after a Claude API compaction act as a verdict on kept thinking. On Claude Fable 5.1, a 200 status with nothing in the `input_transformations` array means that no thinking block failed the prefix check or was dropped. A 400 stating that the block is bound to a different conversation means that one failed, and the message begins with the path of the first offending block.